After a long conversation with many data pulls, a finance engineer worries that a revenue figure retrieved at the start might be misremembered by the time the Word document is built.

The tear-sheet skill in the partner-built S&P Global plugin, from Anthropic's anthropics/financial-services repository, addresses this with what it labels a critical rule: "The files — not your memory of earlier conversation — are the single source of truth for every number in the document."

The files are the intermediate text and CSV files in `/tmp/tear-sheet/`, such as `financials.csv` and `calculations.csv`. When Claude generates the DOCX in Step 4, it is told to read values from them and not to rely on conversation context for financial data. The skill notes that data written to disk is protected from context degradation in long conversations.